A clinic co-director turns on formal sign-off for student work, forgetting that her colleague once wrote a note in the setup describing supervision as informal. The two now contradict each other.

The customize skill of the legal-clinic plugin, in Anthropic's anthropics/claude-for-legal repository, tells Claude to flag the tension when a change would make the clinic profile internally inconsistent. It gives two examples. One is her case: a formal review queue turned on alongside an informal supervision note. The other is a practice area turned on with no jurisdiction rules configured.

The skill has a second rule that matters here: one change at a time. Claude does not respond to the conflict by re-asking the whole setup interview, so her session in `/legal-clinic:customize` stays on the change she asked for.